Beyond ads and social platforms, the Windsor.ai plugin for Claude can query ecommerce, CRM (customer relationship management), finance and data-warehouse systems. Its Claude marketplace listing names Shopify, Amazon Seller Central, Klaviyo, HubSpot, Salesforce, GoHighLevel, Stripe, QuickBooks and BigQuery among the data a user can ask about, and notes that there are more sources besides these.